**I'm writing UI copy for a failed "Sign in with Claude". Is "You cancelled, try again?" accurate?**

*Designer here, and the engineer says the callback URL contains `error=access_denied`.*

It would be wrong for some people. A user who declines does produce `access_denied`, but Sign in with Claude (currently a Beta Service) returns the same value when the user can't approve the request. The code alone doesn't tell you which happened, so wording that blames a cancellation may confuse someone who had no way to approve. Say that the sign-in didn't complete, for example "We couldn't finish signing you in with Claude." On the engineering side, any callback that contains `error` should stop the flow, once the `state` and `iss` checks have been made.